The `tres-import-contacts` skill of the TRES Finance plugin for Claude Code ends its workflow with a summary, presented after all of its GraphQL mutations complete. The summary has three parts: the total contacts imported successfully (meaning the name was set), the total contacts with tags set, and any failures. Each failure is listed with its address and error message.